## The first `tools/call` of an upload

The first `tools/call` of an upload from Claude to an MCP connector tool carries the file's details and no bytes:

```json
{
  "name": "save_to_folder",
  "arguments": {
    "folderId": "fld_8c1a",
    "file": {
      "id": "file-1",
      "name": "Q3 report.pdf",
      "mimeType": "application/pdf",
      "size": 41204133,
      "digest": {
        "algorithm": "sha-256",
        "value": "uU0nuZNNPgilLlLX2n2r-sSE7-N6U4D6ZVe-_rYh2sU"
      }
    }
  }
}
```

The server checks that the user can write to the destination, then checks the quota, type, and size. If it can take the file, it holds off on running the tool and responds with an upload request, which asks Claude to send the file. This flow uses the experimental `io.modelcontextprotocol/files` extension.